**Is "Claude Platform on AWS" a stripped-down version of the Claude API? We rely on batches and file uploads.**

Both were included from the start. Anthropic launched Claude Platform on AWS on May 11, 2026, and the launch gave access to the full Messages API, the Files API, the Message Batches API, Claude Managed Agents, Agent Skills, code execution, and tool use through native AWS endpoints.

The offering brought the Claude API to infrastructure that Anthropic manages and that you reach through AWS. Two things come from the AWS side: billing is AWS billing, and requests authenticate with IAM. Your batch jobs would use the Message Batches API and your uploads the Files API, each through a native AWS endpoint.